# Cost memo: what progress updates add to an agent's bill

**To:** the team running the log-analysis agent on Claude Opus 5.5 (Messages API)

**Question.** Would we spend less if the interface stopped showing progress updates? These are the short notes that Claude Opus 5.5 writes between tool calls about what it found and what it does next. We show them through the beta setting `thinking.display: "updates"`.

**Answer.** Hiding them saves nothing. Progress updates count as output tokens at their full length, and the charge is the same whether the app renders them or not.

**Do not estimate from the screen.** The text that the status line displays is a summary of a longer note. Billing follows the full length, so counting the displayed words understates the output tokens.

**The number of updates varies.** Claude Opus 5.5 writes fewer of them as the effort setting rises, and fewer in long chains of tool calls. A forecast that multiplies tool calls by a fixed note size will therefore be inaccurate, particularly for the longest jobs. Measure again after any change to effort.

**Keep two features apart in reports.** Interleaved thinking is the model's reasoning between tool calls. A progress update is not reasoning: it is written for the person watching. A given response can carry either one or both together, so an empty status line does not show that no reasoning took place.

**Data handling.** Progress updates are eligible for zero data retention on `/v1/messages` requests that use `thinking`. Restrictions apply to Covered Models.